A multi-section report requested from Claude Opus 4.7 on a lean token setting should come with an explicit checklist of the parts to cover. At its lower levels this model confines itself to the stated request and does not volunteer more, and it holds to `low` and `medium` more strictly than Claude Opus 4.6 does. The leanest level, `low`, is the right fit for tasks that are short and scoped. These levels are values of the effort parameter, passed as `output_config.effort` in the Messages API.